No separate batch of eval runs is needed to learn a Claude app's output-token share or its turns per task at the start of a cost search. Both figures can be read from transcripts that the search already produces when it repeats the unchanged configuration to establish the noise bar (the smallest delta worth believing). Together the two readings supply the round-0 diagnostic for the model×effort walk, in which model and effort combinations are compared on cost and score.